Kwame writes grant applications in long weekend bursts. His workaround has been to chop each Saturday into pieces, working with Claude until he hits the five-hour limit and then doing chores until he can continue. He would rather work straight through when a deadline is close.

The Claude Ultra plan fits this pattern, on one condition. Verified Ultra accounts have no five-hour limit, so Kwame can work at his own pace within his weekly limit. A verified account is one that Anthropic has automatically checked, using factors like account and payment history.

If his Ultra account isn't verified yet, a temporary limit applies, so subscribing doesn't guarantee an unbroken session right away. Once the account is verified, that temporary limit is removed. The weekly limits stay in place for verified accounts: one across all models and a separate one for Fable.